Two teams at a regional hospital network had spent a month trying to get a lab system and a scheduling system to exchange patient records, and every week brought another round of mismatched data. Rania, the integration engineer on the project, already used Claude Code and wondered whether it could be made more useful for this kind of work.

The FHIR Developer agent skill is the piece that fits her project. It is an agent skill for Claude Code, meaning a package of specialized knowledge that Claude Code draws on, and it helps Claude Code connect healthcare systems faster and with fewer errors, which improves the interoperability of medical data. Its subject is HL7 FHIR R4, a standard for healthcare data exchange. Rania adds it from inside Claude Code with two commands:

```
/plugin marketplace add anthropics/healthcare
/plugin install fhir-developer@healthcare
```